`RevealAccountComplianceReviewNotices` and `RevealAccountComplianceReviewItem` are IAM actions for compliance review reads on Claude Platform on AWS. The first authorizes `GET /v1/compliance/review/notices`, and the second authorizes `GET /v1/compliance/review/items/{id}`. The activities route uses a different verb: `GET /v1/compliance/activities` maps to `ListComplianceActivities`. CloudTrail classifies each of the three actions as a Management event, its category for control-plane operations.